Sofia, a QA engineer, is tracing a Claude Code run in which a tool returned something unexpected. Her traces show what came back from the call but not the arguments that went in.

She has opened only one of two gates. In Claude Code's OpenTelemetry traces (beta), the `claude_code.tool` span can carry both sides of a call as separate attributes. The serialized input is `tool_input`, which requires `OTEL_LOG_TOOL_DETAILS`. The result is `new_context`, which requires `OTEL_LOG_TOOL_CONTENT` and is absent for the Code Mode tools `REPL` and `Poll`. To get both, Sofia sets both:

```bash
export OTEL_LOG_TOOL_DETAILS=1
export OTEL_LOG_TOOL_CONTENT=1
```

Both attributes also depend on detailed beta tracing: `ENABLE_BETA_TRACING_DETAILED=1` with `BETA_TRACING_ENDPOINT`, plus an allowlisted organization for interactive CLI sessions. That mode is for debugging, not production. Neither attribute is part of the stable span schema, and values over 60 KB are truncated by default.